A logistics analyst named Oyelaran searches the Claude Connectors directory for his company's in-house shipment tracker and gets no results. The engineer who maintains the tracker has already sent him a server URL, saying Claude should be able to reach it. Oyelaran is about to give up and go back to pasting exports into the chat.

An empty search result doesn't close the door. A connector links Claude to an outside app or service, and the directory lists the ones that Anthropic and other providers offer, but a service that isn't in the directory can still be added as a connector if the user has its server URL. Oyelaran has exactly that. He should keep the URL from the engineer at hand and follow Claude's separate procedure for adding a connector that isn't in the directory.